Shell work on a Linux host and admin work in claude.ai belong to separate roles when a Claude Enterprise organization brings up an MCP tunnel. Commands typed in bash or zsh to deploy the tunnel stack are the engineer's job, while an Owner or Primary Owner completes the claude.ai steps. The end result is that MCP servers get added as connectors. This workflow is the Docker Compose setup of an MCP tunnel. Teams deploying to Kubernetes follow the Helm setup in its place.